**Listing only tool events from a session**

*Managed Agents, Python SDK. I want past tool calls and their results, nothing else. Do I have to pull every event and filter it myself?*

No. The list call for session events in Claude Managed Agents (beta) takes a `types` filter, and it returns only the event types that you name. For tool calls and results, pass `agent.tool_use` and `agent.tool_result`:

```python
events = client.beta.sessions.events.list(
    session.id,
    types=["agent.tool_use", "agent.tool_result"],
)
for event in events.data:
    print(f"[{event.type}] {event.processed_at}")
```

The values are the session's event type strings, such as `agent.message` or `session.status_idle`. Webhook event types are a separate set, and some names differ: webhooks use `session.status_idled` where the session's events use `session.status_idle`. Leave the filter out to retrieve the full history.